`taskSessionRetentionDays` makes Claude Desktop on third-party (3P) delete idle tasks automatically. The app removes the task, its copies of attached files, and its outputs, while the task's live artifacts (interactive pages) stay. A conversation started from the home screen that is a task is handled identically. Designs and slide decks made in a task, in such a home-screen conversation, or in a Code session stay on the device until the user deletes them.